Three days into her job as a QA engineer, Wen has been added to a Slack channel full of defect reports. She has seen teammates ask Claude to fix bugs in other channels, but she can't tell whether it can reach the code from this one. Her first plan is to post a fix request and see whether it works.

Claude Tag offers a direct way to find out. Wen asks in the channel:

```text
@Claude what can you access from this channel?
```

This checks which connections the channel has. For bug fixing she is looking for a code connection such as GitHub, which is required because Claude uses it to read the repository and open draft pull requests.

When a connection is missing from the channel, an admin can add it, so Wen's next step in that case is to ask an admin.